**When PR Steward needs more to build and test your code**

Some repositories need a setup script, environment variables, or different network access before their code can be built and tested. For PR Steward, which works on GitHub pull requests for a Claude organization, these come from an organization-shared environment. There are two places to assign one. For the whole organization, go to **Organization settings > Claude Ship** and choose a **Default environment** under **Where it runs**. If one repository needs something else, its **Edit** dialog has an **Environment** entry, and clicking **Change** next to it overrides the organization-wide selection.